After approving a spend limit increase request through the Claude API, a caller can read the outcome from the response. Who asked is in `actor`; the state is in `status` (`"pending"`, `"approved"` or `"denied"`); how, when and by whom it was resolved are in `resolution`, `resolved_at` and `resolved_by`. The body also includes `id`, `created_at`, `period`, `spend_limit` and `spend_summary`. Together these make up the object of type `spend_limit_increase_request` that the beta Approve Spend Limit Increase Request endpoint returns.